**Q: I assume the On-Call Kit just copies CODEOWNERS to decide who Claude tags in an incident. Correct?**

Not quite. The routing tree in the `ONCALL.md` policy of Anthropic's On-Call Kit maps failure classes to owner groups, and CODEOWNERS is only one input. Setup's Mine phase drafts the tree from CODEOWNERS combined with who actually responded to incidents. Conflicts between the two are then resolved in the Interview phase, and the group handles must be real.

One row of the tree is already worded in the template: "Anything company-blocking" goes to the escalation handle with the note "escalate immediately". The policy also limits tagging. Claude mentions an owner only when the tree names one for the diagnosed failure class, a limit that comes from CLAUDE.md rule 12.